A ski resort's booking helper is only needed in winter. The developer plans to shelve it every April and bring it back in November, and he assumes that putting it away is a reversible switch.

In Claude Managed Agents (beta), that plan fails. An agent is the saved configuration that a session is created from, and archiving it is permanent:

```
POST /v1/agents/{agent_id}/archive
```

After this call, which the Python and TypeScript SDKs expose as `client.beta.agents.archive`, the agent is read-only. Sessions that already exist continue, but new sessions cannot reference the agent. No unarchive operation exists.

For a seasonal product, he should leave the agent unarchived and simply stop creating sessions in the off months. If it has already been archived, November's sessions need a different agent, which he can make with `client.beta.agents.create`.